**I'm porting our agent memory code from the Claude API to Amazon Bedrock. Can I keep sending `agent-memory-2026-07-22`?**

No, that header needs to change. On Amazon Bedrock, requests to memory stores (the beta Claude Managed Agents feature that persists agent memory across sessions) use the `managed-agents-2026-04-01` beta header. Don't send `agent-memory-2026-07-22` there.

Bedrock is the only one of the four supported platforms that works this way. The Claude API, Claude Platform on AWS, and Claude Models on Google Cloud (Anthropic managed) all require `agent-memory-2026-07-22` for memory store calls. Keep the two AWS offerings apart when you configure this: Amazon Bedrock takes `managed-agents-2026-04-01`, and Claude Platform on AWS takes `agent-memory-2026-07-22`. If one codebase targets several platforms and sets headers explicitly, choose the value by platform.